**New to this, and an old note of mine says to read `docs/usage-guide.md` for the Claude Managed Agents self-hosted sandboxes. It isn't anywhere in claude-quickstarts. What am I supposed to follow instead?**

Follow the README inside the directory of the provider you plan to use. When the self-hosted sandboxes examples moved from anthropics/claude-cookbooks to anthropics/claude-quickstarts, both `docs/usage-guide.md` and `docs/upgrade-guide.md` were removed.

Each provider's README is now its own runbook. It covers four stages: setting up, deploying, registering the webhook and testing. For example, someone running sandboxes on Modal would work from the README in `modal/`, and someone on Vercel would work from the one in `vercel/`, both under `managed-agents/self-hosted-sandboxes`.